**The `max_resumes` argument in Python**

`max_resumes` is the argument of `BetaAutoResumeMiddleware`, in the Anthropic Python SDK, that caps the resuming requests for each Resumable Messages turn (Claude API, beta). The middleware is passed when the client is created, and the code below allows three resuming requests before printing `stop_details` from the final message:

```python
from anthropic import Anthropic, BetaAutoResumeMiddleware

client = Anthropic(middleware=[BetaAutoResumeMiddleware(max_resumes=3)])

with client.beta.messages.stream(
    model="claude-opus-5-6",
    max_tokens=32768,
    messages=[{"role": "user", "content": "Write a 20,000-word guide to SQL indexes."}],
) as stream:
    response = stream.get_final_message()

print(response.stop_details)
```

The API bills each request, and the response can be unfinished if the limit is reached.